A university's IT developer is about to retire a research team from its Claude Enterprise setup. The confirmation dialog in his admin tool warns, "Everyone on this team will lose their account," and he wants to check that the warning is true.

It is wrong. When the Admin API deletes a group with `DELETE /v1/organizations/rbac_groups/{rbac_group_id}`, the group's members remain members of their organizations. Two other things do change. The people lose the permissions of the roles attached to the group, and if the group had a spend limit, that limit stops applying to them.

An accurate dialog therefore says that the researchers stay in the organization, that permissions granted through the group's roles go away, and that any group spend limit no longer covers them. The last point matters to whoever relied on that cap. The request itself needs the `write:rbac_groups` scope.